Running a single Claude Code prompt on Opus 5.5 at the faster, costlier speed looks like this:

```bash
claude -p "Summarize this project" --model claude-opus-5-5 --settings '{"fastMode": true}'
```

Passing `fastMode` through `--settings` at launch is the requirement for using `/fast` in non-interactive mode when you aren't in a cloud session. Any later switch of fast mode on or off is limited to the session that you started this way.